**Q: Our service has both blocking and non-blocking Claude streaming paths in Java. Does `MessageAccumulator` attach the same way in each?**

The attachment point differs. `MessageAccumulator` is the Anthropic Java SDK helper that collects streamed events into a `Message`. On the synchronous path, insert a `peek()` step into the pipeline from `streamResponse.stream()`, where `streamResponse` is the `StreamResponse` returned by `createStreaming`. On the asynchronous path, call `accumulate(event)` in the lambda given to `subscribe()`.

```java
// Synchronous
streamResponse.stream()
    .peek(messageAccumulator::accumulate)
    .forEach(event -> IO.println(event));

// Asynchronous
client.async().messages()
    .createStreaming(createParams)
    .subscribe(event -> messageAccumulator.accumulate(event))
    .onCompleteFuture()
    .join();
```

In either mode, build the accumulator with `MessageAccumulator.create()` and read `messageAccumulator.message()` once the stream has finished. `createParams` is the request's `MessageCreateParams`.